**Checking which variant a union holds in C#**

To tell whether a Claude API content block is a tool use block, C# code on SDK v12 compared a string from a `JsonElement`: `block.Type.GetString() == "tool_use"`. On v13 the test compares against an enum member through `Value()`. When the plain string is needed, including values unknown to the installed SDK version, `Raw()` supplies it. Both methods are called on the `Type` of union classes such as `ContentBlock` and `RawMessageStreamEvent`, now typed `ApiEnum<string, T>` with one `T` member per variant.

```csharp
if (block.Type.Value() == ContentBlockType.ToolUse) { }
var raw = block.Type.Raw();
```